**How do the image tiers compare between Haiku models?**

*We send scanned diagrams, often around 2,000 by 1,500 pixels. I assumed every Haiku model scales them down the same way.*

They differ. Claude Haiku 4.5 and earlier Haiku models are on the standard tier, which downscales an image once it exceeds 1,568 pixels on the long edge or 1,568 visual tokens. Claude Haiku 5.5 is on the high-resolution tier, where downscaling starts above 2,576 pixels on the long edge or 4,784 visual tokens. Large images can therefore cost more tokens after you migrate. At your typical size of 2,000 by 1,500 pixels, expect about 2.5 times as many visual tokens on Claude Haiku 5.5 as on Claude Haiku 4.5.